The Prompt Generator tool was introduced on May 10, 2024. Its main purpose was to help users create high-quality prompts tailored to specific tasks. Both the date and the purpose appear in the evaluation output of the Claude Cookbook's "Retrieval augmented generation" guide, which Anthropic published on July 2, 2024.